**Our log-search MCP server can return 20 MiB for a broad query. Will self-hosted Claude Managed Agents accept that?**

It won't. A self-hosted Claude Managed Agents server refuses any response from a Model Context Protocol (MCP) server that is larger than 8 MiB, and 20 MiB is far over that line. MCP servers are the services that give agents tools for working in other systems, and your self-hosted server is what connects to them. When it refuses an oversized response, the model reads an error in place of the tool's result. Staying at or under 8 MiB avoids the refusal, although long results are still shortened and the model might read only part of one. Have the log-search tool return less data per call.